The message on a Claude Tag API `400` that lacks an error code names what you need to correct. Either the input is invalid, or the operation doesn't apply to the channel, workspace, Bundle, or organization in question. Three invalid inputs in Bundle requests illustrate the first case: a repository entry in none of the repository entry forms, an unknown field in a plugins request, and an added plugin entry that isn't a plugin ID. The API is a beta for Claude Enterprise organizations.